A developer who wants to see the Claude Agent SDK combine web search with document creation can study a demo that writes professional resumes. It researches a named person on the web and then produces a resume for them. That example is called Resume Generator, and it lives in the `resume-generator` directory of the anthropics/claude-agent-sdk-demos repository.